# The life of a streamed `tool_use` block under strict mode

A tool definition on the Claude API that sets `strict: true` makes Claude's inputs for that tool follow the tool's JSON Schema. When the response is streamed, each call is carried by a `tool_use` content block, and that block passes through three stages.

**Opening.** The block starts when the call's first piece of input is ready to send.

**Filling.** Input reaches the client in one of two rhythms. Parameters may come one after another, or the complete input may land in one delivery when the call ends. A request that uses a JSON output format gets the whole call at the end, and so does a request that Inference hooks govern. Those two are examples and not a full list, so a client needs to handle both rhythms.

**Closing, or failing to close.** A finished block receives a `content_block_stop` event. A call can also break off after some of its input has already been delivered. Such a block stays open, which shows in three ways:

- It never receives `content_block_stop`.
- Its input is cut short.
- It is the last block in the stream, with nothing after it.

The stream around an unfinished call ends with `stop_reason: "schema_enforcement_failed"`, with an early stop such as `max_tokens`, or with an `error` event. A handler that watches for only one of these misses the other two.

Whichever ending occurs, leave the open block out of the next request. Tool calls from a response should be run only when the stream ends with `message_stop` and the stop reason is `tool_use`.